A film post-production house made an account on its login server for the agent that files render jobs. An engineer then typed the agent's ID into both boxes of the linking form, and a colleague flagged it in review.

The agent runs on self-hosted Claude Managed Agents, whose deployment signs workload authorization grants, and the login server is Keycloak. Keycloak doesn't check a grant's `agent_id`, so each agent has its own user, linked to the agent. On the user's **Identity provider links** tab, the engineer links the identity provider that represents the deployment. The two boxes take different values:

* **Username:** the agent ID.
* **User ID:** the grant's `sub`.

The `sub` is the deployment's issuer URL with `wimse` replacing `https`, followed by `/issuers/default/agent/` and the agent ID. A tenant ID from the operator, if one is given for the agent, takes the place of `default`.